**I take it the MyCase plugin has just one tool for creating case stuff, something like create_case?**

There is a `create_case` tool, but it is one of several. The 8am MyCase plugin, which links Claude to MyCase, 8am's legal practice management software, includes six creation tools built around cases. Besides `create_case`, they are `create_case_document`, `create_case_note`, `create_case_stage`, `create_case_status_update` and `create_case_subfolder`. Going by their names, they cover the case itself along with its documents, notes, stages, status updates and subfolders. Having Claude add records in MyCase is a capability of the Advanced MyCase plan, and Claude can change only what the signed-in MyCase user is allowed to change.